Mei is designing one database table to hold agent edits, new API keys and billing changes from her team's Claude organization. She had begun writing a separate parser for every event and wants to know which columns can be shared.

Platform activities from the Claude Compliance API (`GET /v1/compliance/activities`) have common fields. Types such as `platform_agent_updated`, `platform_api_key_created` and `platform_billing_upgraded_to_prepaid` all carry an `actor`, which is an APIActor, UserActor, UnauthenticatedUserActor or one of 9 more actor types. They also have the optional fields `id`, `created_at`, `organization_id` and `organization_uuid`, so those columns should allow empty values.

A top-level `workspace_id` is less widely shared. Agent and agent-session activities include it as an optional field, whereas `platform_api_key_created` puts the workspace inside `scope` and the prepaid billing activity has no workspace field.